# Design note: tracing output back to a Claude Code cloud session

**Goal.** A reviewer who sees a commit, comment, or report that Claude produced should be able to open the run behind it. This applies to Claude Code cloud sessions, available on Pro, Max, Ultra, and Team plans and to Enterprise users with a seat that includes Claude Code.

**What makes it possible.** Every cloud session has a transcript URL on claude.ai. The session finds its own identifier in the `CLAUDE_CODE_REMOTE_SESSION_ID` environment variable, so a link can go into PR bodies, commit messages, Slack posts, or generated reports.

**Commits.** Claude Code tells Claude to append a git trailer, a labeled line at the end of the commit message, in the form `Claude-Session: <url>`. A team that doesn't want this instruction sets `attribution.sessionUrl` to `false`. The setting must be in a settings file that the session reads.

**Slack messages and report files.** For output that is neither a commit nor a PR, have Claude run this command and use what it prints:

```bash
echo "https://claude.ai/code/${CLAUDE_CODE_REMOTE_SESSION_ID/#cse_/session_}"
```

The substitution matters because the two prefixes differ. The variable's value begins with `cse_`, while the transcript URL expects `session_`.

**GitHub comments.** The same output can go into a comment. Posting one needs no setup, since cloud sessions include built-in GitHub tools for reading issues, listing pull requests, fetching diffs, and commenting. They authenticate through the GitHub proxy with whichever GitHub authentication method you configured, which means your token stays out of the container.